When HR has to decide on disciplinary action after an internal investigation, it is given the facts without legal analysis, a result for every allegation (Sustained, Not Sustained or Inconclusive) and a recommended action. Anthropic's employment-legal plugin, in the claude-for-legal repository, packages these under the heading "Confidential — HR Use Only — Do Not Distribute". The plugin's internal-investigation skill calls this document the HR summary.